# Decision guide: proxy and gateway settings for third-party deployments of Claude Desktop

Claude Desktop v1.44121.1 (2026-09-02) added or changed several network settings for third-party (3P) deployments. Pick by the problem to be solved.

**All traffic should go through one corporate HTTP proxy.** Use `egressProxyUrl`. It was added to route the app's traffic and the agent's traffic through that proxy instead of following the operating system's proxy settings.

**The proxy should vary by request.** Use `egressProxyPacUrl`, which lets a PAC (proxy auto-config) file choose the proxy each time. When both keys are set, the PAC file wins. The app reads the two keys only from device management or the local configuration file. On macOS and Windows, Cowork's workspace follows the pinned proxy as well.

**Proxy variables already live in Claude Code's managed settings.** The release changed `HTTPS_PROXY`, `HTTP_PROXY` and `NO_PROXY` in the `env` block so that they apply to Chat, Cowork and Code sessions even on a computer that has a system proxy configured. The block can be in `managed-settings.json` or in the organization's server-managed Claude Code settings. The host names here are placeholders:

```json
{
  "env": {
    "HTTPS_PROXY": "http://proxy.example.com:8080",
    "HTTP_PROXY": "http://proxy.example.com:8080",
    "NO_PROXY": "internal.example.com"
  }
}
```

**A gateway sends keep-alive pings while the upstream model is silent.** This calls for a timeout setting, `inferenceStreamIdleTimeoutSec`. It sets how many extra seconds Chat, Cowork and Code sessions wait for model output on a streaming response that carries only keep-alive pings. The range is 300 to 1800 and the default is 300. The key applies to the gateway provider only.